**Certificate checks on Windows**

Certificate checks are one of the connections left in place by the Locked down security profile, the example configuration of Claude Desktop on third-party (3P) for air-gapped or maximally restricted environments. On Windows, the app has the operating system ask DigiCert whether the certificates that signed the app have been revoked. An organization may block these requests, and in that case its firewall should reject them immediately. The app then runs without the check.